**How long do conversations stick around?**

*"I heard the cloud environment expires after 30 days, so I figured chats vanish then too. True? And what happens when someone removes a project?"*

The 30-day expiry applies to a chat's cloud environment. In the unified Claude experience on Team plans, conversations themselves are kept until the member deletes them.

Deleting a project deletes the conversations in it, along with the project memory.

Two caveats apply. Deletion finishes in the background, and Anthropic may retain content flagged by its trust and safety systems or as required by law. Before removing a project, check that nobody still needs its conversations or memory.